**Which skills keep their tool frontmatter with `allowManagedPermissionRulesOnly`?**

*If we enable `allowManagedPermissionRulesOnly` for Claude Code, will it break the skills we deploy ourselves? And will skills lose their ability to block tools?*

No on both counts. The key makes Claude Code v2.1.282 or later ignore the `allowed-tools` frontmatter in skills from places such as a repository's `.claude/` directory or `~/.claude/skills/`, but skills that come from managed settings are unaffected and keep the field. Bundled skills keep their `allowed-tools` too.

Blocking is untouched as well: a skill's `disallowed-tools` frontmatter continues to apply while the key is set.